Because model capability continuously evolves, the startups interviewed for an August 20, 2026 guide dropped even groundbreaking features and critical scaffolding as soon as these turned into sunk costs. Little of what they built was regarded as permanent, and many of the companies counted the constant rebuilding among their competitive advantages. Michael Segner's "The Claude Code guide for startups," drawn from interviews with more than a dozen companies, names this principle "Build for rebuilding" and lists it as Rule 4.